**Runbook: keeping an inline JWKS current for Claude API federation**

*Applies to:* an Anthropic federation issuer for a SPIRE trust domain that was registered in `inline` mode for Workload Identity Federation. This mode serves deployments whose SPIRE OIDC Discovery Provider cannot be reached from the public internet. The JSON Web Key Set (JWKS) is registered directly with Anthropic as `"jwks": {"type": "inline", "keys": [...]}`. Anthropic never contacts the `issuer_url` in this mode. It only compares that value with the `iss` claim of the workload's token, the JWT-SVID.

*When to run:* at every SPIRE JWT signing key rotation. Rotation is frequent. By default it follows the CA schedule (`ca_ttl`, 24 hours).

*Manual procedure:*

1. Fetch the current keys from a host that can reach the provider:

   ```bash
   curl https://oidc-discovery.prod.example.com/keys
   ```

2. Add the new key from the returned `keys` array to the issuer's inline keys. This must happen before workloads start presenting tokens signed with it.
3. Wait until the tokens signed with the superseded key have expired.
4. Remove the superseded key from the issuer.

*Warning:* step 4 is required. A stale key that stays in an inline JWKS remains trusted indefinitely.

*Automated procedure:* SPIRE Server can export the keys without a public discovery endpoint. Configure one of its BundlePublisher plugins, `aws_s3`, `gcp_cloudstorage` or `k8s_configmap`, and set `format = "jwks"`. On every rotation the plugin pushes the JWT signing keys to the external storage. The push reaches that storage only, so a second step updates the issuer's inline keys through the Anthropic Admin API. The ordering in steps 2 to 4 applies to that update as well.